**Q: I thought interactive widgets only worked with remote MCP servers. Does going local with MCPB mean giving them up?**

No. MCPB servers, which are local MCP servers packaged with their runtime, can serve UI resources exactly as remote MCP apps do. The build-mcpb skill in the mcp-server-dev plugin explains that the widget mechanism is transport-agnostic. Its examples are a local file picker that browses the actual disk and a dialog that controls a native app.

To learn how to author widgets, use the build-mcp-app skill in the same plugin, which covers interactive UI such as forms, pickers and confirm dialogs rendered inline in chat. That material works the same for MCPB. The only difference is where the server runs.